**Our gateway tokens last 60 seconds and the self-hosted Claude Managed Agents server refuses them. Why?**

Check `inference.credentials.renew_before`, which defaults to `90s`. The server refuses any token that is valid for less than this value, and a 60-second token falls under the default.

The setting applies with `inference.provider: gateway` and the `oauth_exchange` credential supplier, which uses short-lived tokens. It says how early the server replaces a token. The server stops using a cached token this long before the token expires, and gets another one for the next model call. Keep the value below your tokens' lifetime. For 60-second tokens, one value that satisfies the rule is:

```yaml
inference:
  credentials:
    supplier: oauth_exchange
    renew_before: 30s
```